A freelance developer is adding a shopping assistant to a client's bookstore app and needs to know what has to be ready before the assistant object can be created, and what can wait.

In Anthropic's commerce-agents repository, `ShoppingAgent` from `shopping_agent_runtime` is constructed with a `backend` (the deployment's own `StorefrontBackend`), a `skills_dir` and a `config`, which is a `ShoppingAgentConfig`. Two more arguments are optional: `memory_store`, a `commerce_common.memory.MemoryStore`, and `client`, which `docs/deployment.md` describes.

```python
from pathlib import Path

from shopping_agent import ShoppingAgentConfig
from shopping_agent_runtime import ShoppingAgent

agent = ShoppingAgent(
    backend=your_backend,
    skills_dir=Path("shopping-agent/skills"),
    config=ShoppingAgentConfig(brand_name="Your Store"),
    memory_store=your_store,   # optional
    client=your_client,        # optional
)
```

The developer supplies the bookstore's backend, puts the store's name in `brand_name`, and can leave the last two arguments out of a first version.